Whether Claude Code let an MCP (Model Context Protocol) tool call go ahead, and who or what decided, can be read from its OpenTelemetry logs. The record states allowed or denied and attributes the choice to one of config, a hook, or the user. To see the server and tool as well, turn on `OTEL_LOG_TOOL_DETAILS=1`, which puts `mcp_server_name` and `mcp_tool_name` in the `tool_parameters` payload. The event holding this record is `tool_decision`.